**Q: We have a server component written in another language that needs full control over Messages API requests. Should it mirror what our iOS team does with Claude for Foundation Models?**

Use one of the Client SDKs for that component, since they are the route to direct Messages API access in other languages. Claude for Foundation Models, a beta Swift package, has a narrower job and is not a general-purpose Messages API client. Its public surface consists of the provider conformance for Apple's Foundation Models framework plus the types that configure that provider or report on it. Examples are `ClaudeLanguageModel`, `ClaudeModel`, `AuthMode`, `ClaudeServerTool` and `ClaudeServerToolActivity`. Your iOS team talks to Claude through Apple's `LanguageModelSession`.